`thinking-binding-controls-2026-08-01` has to reach the platform for a Claude response to contain `input_transformations`. Without this beta, thinking drops are silent, and that silence is no evidence of a clean history. One way to lose it is on Google Cloud, which reads only one `anthropic-beta` header and ignores the rest. Put all beta names in a single header, separated by commas:

```
anthropic-beta: thinking-binding-controls-2026-08-01,compact-2026-09-04
```

Not every platform accepts every beta.